**Q: How do I cut Claude off from my personal Microsoft account?**

Go to Customize > Connectors in Claude and disconnect the Microsoft 365 connector there. You can also remove the permission in your Microsoft account. Both steps are yours to take, since a personal account (Outlook.com, Hotmail, Live, or MSN, connected on a Free, Pro, Max, or Ultra plan) runs on your own consent, with no admin step, and Microsoft Entra controls such as Conditional Access and app assignment don't apply to it. Be aware that content Claude has retrieved is part of your chat, and tool call results in stored chats are retained.